**Troubleshooting: Claude Platform docs lookups in Claude Code**

*Symptom: the session has a `search_docs` tool, but it is unclear whether it searches Claude Platform documentation.*

Check the tool's full name. Claude Code builds it from the prefix `mcp__` and the name of the MCP server that supplies the tool. In `mcp__claude-platform-docs__search_docs`, the server name includes `claude-platform`, so the tool belongs to the Claude Platform docs MCP server. If the server name lacks that string, the tool belongs to some other server, whatever its short name says, and it should not be treated as the Claude Platform docs search.

*Symptom: no server with `claude-platform` in its name is connected.*

The docs server's tools are unavailable in this session, so fall back to a web fetch tool or `curl`. Request the docs URL that ends in `.md`, and the response is Markdown. Make the request before concluding that network access is blocked.

*Symptom: the right server is connected, but a call to one of its tools fails.*

A failed call triggers the same fallback. For instance, a developer who suspects that a parameter's default has changed can pull the Claude Platform release notes directly:

```bash
curl https://platform.claude.com/docs/en/release-notes/overview.md
```

That page holds dated entries for anything added or changed among models, features, parameters and defaults. If the doubt is instead about whether a feature exists where the application runs, fetch the Features Overview, which lists each feature with its purpose and where it is available:

```bash
curl https://platform.claude.com/docs/en/build-with-claude/overview.md
```